# Decision Guide: Which Template Does `/one-pager` Use?

The `/one-pager [company]` command belongs to the Investment Banking plugin in Anthropic's anthropics/financial-services repository on GitHub. Given a company name or ticker (it asks for one if the argument is missing), it produces a strip profile, meaning a professional one-page company profile for pitch books and deal materials, on a branded PowerPoint template. The template is settled before the slide is built.

**First question: are template skills already installed?** Claude searches the skills directory with this command:

```bash
ls skills/ | grep -E "ppt-template|brand-guidelines"
```

**If matches appear** (names such as `techcorp-ppt-template` or `gs-brand-guidelines`), Claude lists them for the user and asks which one to use, or whether a clean professional format is preferred. A chosen template skill is loaded like this:

```
skill: "[template-name]"
```

**If nothing matches**, Claude asks: "Do you have a branded PowerPoint template file to use? If so, provide the path. Otherwise I'll use a clean professional format."

- **A path is given.** Claude analyzes the template's structure to understand its layouts, then picks a layout suited to one-pager content.
- **No file is given.** The clean professional format is used.

Whichever branch applies, the next step is the same. Claude loads `skill: "strip-profile"` to create the profile, and that step opens with two clarifications: confirming that the output is a single slide, and asking the user about any specific areas the profile should focus on.